Copying recent turns over exactly, thinking blocks and all, is required after a summary, yet exact copying alone does not guarantee that the thinking in them still counts as valid. An application that returns thinking blocks to a Claude model with preserved thinking also has to satisfy a set of requirements, and among them is a limit on where the history may be split between summarized and retained messages. In keep-tail compaction (beta, Claude Messages API), these requirements are known as the conditions for kept thinking.